# Specification: handling `organization_id` in a Plugins API client wrapper

This specification covers a thin HTTP wrapper around the Plugins API, which is available to Claude Enterprise organizations only. The `organization_id` query parameter tells the API which organization under a shared parent organization to read.

```http
GET /v1/organizations/plugins?organization_id=<organization UUID>
x-api-key: <key>
anthropic-version: 2026-10-21
```

**Rule 1: attach it to reads only.** Any `GET` endpoint takes the parameter. Writes do not accept it, so the wrapper leaves it off when it writes.

**Rule 2: treat it as optional, with one exception.** A request that omits it reads the organization where the key was created. A key with no organization of its own has no such fallback and must always supply it, so the wrapper refuses to send that key's request without a value.

**Rule 3: check the format early.** Two forms are valid: the organization UUID from claude.ai's settings and its `org_`-prefixed form. The API answers `400` to any other value, such as an organization's display name.

**Rule 4: do not report a `404` as a single cause.** The wrapper's error message lists every possibility:

- The named organization is not under the key's parent.
- The Plugins API is not available to the named organization.
- The key cannot read linked organizations and named one other than its own.
- The key has no organization of its own and the Compliance API is off.

The last case affects every request from that key, whichever organization it names. It differs from a `read:compliance_org_data`-only key that does have an organization, whose `GET` requests return `400` while the Compliance API is off.